Both Claude products can call the Usage and Cost Analytics API, which is in beta, but each one authenticates with its own kind of credential. A Claude Console (Claude Platform) organization sends an Admin API key (`sk-ant-admin01-...`) or another Admin API credential. A Claude Enterprise (claude.ai) organization sends an Analytics API key. The legacy Usage and Cost API, by contrast, is unavailable to Claude Enterprise.